**`program_error` after a broken workflow rule**

`program_error` is one way that a workflow run can end in Claude Managed Agents (beta). A workflow is a program that an agent writes to run many agents, and the server has rules for workflows that aren't listed. If the server finds after the run's start that the workflow breaks such a rule, other than a limit, the client first gets a `workflow_run.error` event. The run can then end with `program_error`.